Suppose a guest posts in a Slack thread where Claude is working, Claude is shown the message, and the guest then deletes it. The message is gone from Slack, but Anthropic's record of that conversation still has it, held as the organization's data. The same applies to an edited message, a removed file, or a post from anyone else in the conversation: once recorded, the item isn't removed by a change in Slack. That record is the Claude Tag session transcript.